**Prompt caching for documents that Claude cites**

Prompt caching applies to the source documents in a Claude API request with citations. It cannot directly cache the citation blocks generated in responses. `cache_control` goes on the top-level document content block, as in this Python SDK call, where `handbook` is a string of at least the minimum cacheable length:

```python
client = anthropic.Anthropic()

response = client.messages.create(
    model="claude-opus-5-6",
    max_tokens=1024,
    messages=[{
        "role": "user",
        "content": [
            {
                "type": "document",
                "source": {"type": "text", "media_type": "text/plain", "data": handbook},
                "citations": {"enabled": True},
                "cache_control": {"type": "ephemeral"},
            },
            {"type": "text", "text": "How are vacation days requested?"},
        ],
    }],
)
```

Later requests with the same document benefit from the cached content.